A developer at an online bookstore expects the company's new Amazon S3 bucket to be a one-way drop box: Anthropic puts data in and never touches it again. The bucket serves a book-recommendation assistant on Claude Platform.

The traffic goes both ways. The bucket is customer-owned storage, which Enterprise Frontier Safeguards allows an organization to bring. Anthropic's systems write the organization's Sealed Safety Data to the bucket, and they read it back in order to run automated safety monitoring. That monitoring checks prompts and responses for misuse, and it is fully automated, so no person sees the content at that step.

The developer therefore plans for both writes and reads by Anthropic's systems. For an Amazon S3 bucket, AWS CloudTrail is the place to look at Anthropic's calls.